To track lost reasoning in a tax-form walkthrough bot on Claude Fable 5.2, a developer increments a counter whenever a response reports discarded reasoning. The total looks alarming.

That counter measures the wrong unit. Under preserved thinking in the Claude API, a `thinking` block stays valid only while the `system` prompt, `tools` and earlier messages come back as they were sent. With `drop_block` set, each response lists what was dropped in `input_transformations`. A block that has failed once fails again on every later request that replays it, so summing entries per request counts the same loss repeatedly.

The right unit is *new* dropped blocks per conversation. The developer keeps one set of already-seen blocks per conversation, keyed by `signature` (by `data` for a `redacted_thinking` block), and counts a block only the first time it appears. The replay script `drop_block_probe.py` counts this way.